A recipe chat on a cooking site shows replies word by word. To feel quick, it grabs the reply's identifier the moment it appears and lets the cook's next question go out straight away. Fast typists occasionally hit a 404 error.

The site combines streaming with message threads, the beta Claude Messages API feature (header `message-threads-2026-08-12`) in which each turn names the previous response in `previous_message_id` and sends only new messages. The two work together, but timing matters. The response `id` is delivered in the `message_start` event, at the start of the stream. A continue request that goes out before the stream finishes can return a 404.

The fix is to save the `id` from `message_start` and hold the next question until `message_stop` arrives. After that event, the site sends `"thread": {"type": "continue", "previous_message_id": "<previous id>"}` with the saved value.